**Effect of disabling the nested-session tools**

`mcp__ccd_session__start_session` and `mcp__ccd_session__hand_off_to_session` are the tool names that an administrator adds to `disabledBuiltinTools` to block nested sessions in Claude Desktop on third-party (3P). Nested sessions are separate sessions that Claude starts for a task in Code. With both names in the key, Claude can't start one. The block holds when a user asks Claude to start a nested session, and it also holds from inside a nested session.